**The version warning from `claude daemon status`**

`claude daemon status` prints a warning when the running Claude Code supervisor, the background service behind agent view (research preview), is on a different version than the `claude` that was invoked. The mismatch happens after an update that the supervisor hasn't restarted into yet. Both versions appear in the warning, which says to run this command to pick up the new version:

```bash
claude daemon stop --any
```